Yash Tekriwal, Head of Education at the sales outreach platform Clay, called retaining and categorizing data accurately a major challenge. In Anthropic's Clay case study he said manual processes are time-consuming and prone to human error, "with accuracy rates often between 50-70% even with incentives for quality." He considered AI better for these repetitive tasks, and he said AI-powered tooling had been "a multiplicative force" for Clay at its size.